To keep costs in check, the developer of a genealogy site sets a kitchen timer and stops each long agent job when it rings. What he really wants is a limit in dollars.

A session budget in Claude Managed Agents (beta header `managed-agents-2026-04-01`) is a hard spend cap on one session. It goes in the `budget` field of the creation request:

```bash
curl -X POST https://api.anthropic.com/v1/sessions \
  -H "Content-Type: application/json" \
  -H "x-api-key: $ANTHROPIC_API_KEY" \
  -H "anthropic-version: 2026-10-21" \
  -H "anthropic-beta: managed-agents-2026-04-01" \
  -d '{
    "agent": { "type": "agent", "id": "agent_abc123" },
    "environment_id": "env_abc123",
    "async_tools": { "type": "enabled" },
    "budget": {
      "type": "limit",
      "max_list_cost": { "amount": "2500", "currency": "USD" }
    }
  }'
```

The `amount` is in cents, so this cap is $25.00. Three conditions apply. Spending is measured at list price. USD is the only currency. The budget is create-only, which means that a session started without one cannot be given one afterward.